If accuracy suffers after a Claude model change, some prompt leftovers are worth checking first. Anthropic's support-desk evaluation saw Claude Opus 5 regain accuracy when any of three items was taken out: rules that contradicted each other, a homemade scratchpad at odds with the model's own thinking, or a thinking setting that had been retired. These make up the category of stale text that no longer fits the model, which is paid for in accuracy instead of spend.